`"x-mcp-header": "Method"` is an allowed annotation under Model Context Protocol (MCP) SEP-2243, created 2026-02-04 for the Streamable HTTP transport, even though the name echoes a standard header. The `x-mcp-header` property marks a tool parameter to be sent as an `Mcp-Param-{Name}` HTTP header, so this value produces `Mcp-Param-Method`. It does not produce `Mcp-Method`, the standard header that mirrors the request's `method` field. The SEP is a Final record of the accepted design, and the current MCP specification is the authority.